How many workspaces does your credential cover? The answer determines how a Messages API request on Claude Platform gets its workspace, which matters when you offer Enterprise Frontier Safeguards (EFS), as the wrong workspace can serve a request without EFS. With a Developer API key for a single workspace, the workspace comes from the key's scope. With a credential for several workspaces, you make the selection yourself through the `anthropic-workspace-id` header.